**Dividing ID token validation between you and your library**

Validation work in Sign in with Claude, a Beta Service, falls into three groups. The signature and the expiry (`exp`, which must be in the future) are usually checked by the JWT library. The issuer and audience are often skipped until you pass what they should be: `https://identity.anthropic.com/users` for `iss` and your client ID for `aud`. The last check is yours to write: the token must contain the random value that you saved before redirecting the user to Claude. Reject the token if any check fails, including that final one on the `nonce` claim.